The Azure-hosted variant of Microsoft Foundry limits Claude's web fetch tool by version and leaves the model open. Web fetch retrieves webpages and PDF documents, and all models can use it through the Messages API on these deployments. The condition is that the tool's `type` is `web_fetch_20250910`, the basic version, which has no dynamic filtering, response inclusion or cache bypass.

```json
{
  "type": "web_fetch_20250910",
  "name": "web_fetch",
  "citations": {"enabled": true}
}
```